**Odd one: a channel that two of our Grid workspaces share seems to ignore its own Claude Tag settings, though the API clearly returns them. Which should I believe?**

For this kind of channel, the API response isn't conclusive. When a Slack channel is shared across Enterprise Grid workspaces, Claude might use only your Slack defaults, whatever the Claude Tag API returns for the channel. Slack defaults are the organization-wide values set in claude.ai.

A read with `include_inherited` set to `true` can show a channel-level or workspace-level value while Claude is working from the defaults alone. When you audit shared channels, check your Slack defaults against your policy as well. The Claude Tag API is in beta, for Claude Enterprise organizations only.